**I've integrated flight APIs before. With Amadeus Travel Builder, does my app need a separate request per airline, and can it go beyond simple round trips?**

A single call returns priced offers from multiple airlines, according to the marketplace listing for the Amadeus Travel Builder plugin. The relevant component is `flight-search`, which is for writing application code that calls the Amadeus Travel Builder APIs to search flights. Round trips are only one of the supported kinds of search: the listing names one-way, return and complex multi-city searches. An application built with this Claude plugin from Amadeus can therefore request a multi-city itinerary and receive priced offers from several airlines in that one call.